# Worked example: sending a release-notes task from Python to a self-hosted server

An application built for hosted Claude Managed Agents has an agent draft release notes. Its team now runs a self-hosted server, which has the same API. Some features there need a server setting first, some hosted examples need a change, and some features differ, so the team checks the documented differences from the hosted service before moving.

**Connection.** SDK and CLI examples from the hosted guides reach the self-hosted server when they run in the terminal where `ANTHROPIC_BASE_URL` and `ANTHROPIC_API_KEY` (the server API key) are set. In cURL examples, `https://api.anthropic.com` must become `$ANTHROPIC_BASE_URL`.

**Task.** The hosted version used outcomes, in which a grader checks the work against a rubric. A self-hosted server doesn't offer them and answers `user.define_outcome` with a `400` error, so the task goes into a `user.message` event.

**Loop.** The first example in the hosted Session event stream guide closes the stream at any pause. This Python SDK loop, run once the session is idle, keeps reading when `stop_reason.type` is `requires_action`, which means the session has paused for a tool call:

```python
import os

from anthropic import Anthropic

client = Anthropic()
session_id = os.environ["SESSION_ID"]

with client.beta.sessions.events.stream(session_id) as stream:
    client.beta.sessions.events.send(
        session_id,
        events=[
            {
                "type": "user.message",
                "content": [
                    {"type": "text", "text": "Draft release notes in five bullets."}
                ],
            },
        ],
    )

    for event in stream:
        match event.type:
            case "agent.message":
                for block in event.content:
                    if block.type == "text":
                        print(block.text, end="")
            case "session.error":
                error_message = event.error.message if event.error else "unknown"
                print(f"\n[Error: {error_message}]")
            case "session.status_idle":
                if event.stop_reason.type != "requires_action":
                    break
            case "session.status_terminated":
                break
```

If the agent uses custom tools or tool confirmations, your code must also answer those calls. The loop doesn't reconnect if the server closes the stream.